# Worked example: Claude Code on a Windows desktop

Priya maintains a Windows-native project and wants to use Claude Code on it.

She starts with the basic requirements. Claude Code asks for at least 4 GB of RAM, an x64 or ARM64 processor, an internet connection, one of Bash, Zsh, PowerShell or CMD, and a location in a country that Anthropic supports. Her x64 desktop with 16 GB qualifies.

Next comes the environment. Claude Code runs natively on Windows, in WSL 2 or in WSL 1. WSL 2 is meant for Linux toolchains or sandboxed command execution and is the only option with sandboxing. WSL 1 is for cases where WSL 2 is unavailable. Her tools are Windows-native, so she goes native and accepts that sandboxing is not supported there.

She pastes the PowerShell installer:

```powershell
irm https://claude.ai/install.ps1 | iex
```

The reply is `'irm' is not recognized as an internal or external command`. Her prompt reads `C:\` with no `PS` in front, so she is in CMD, which has its own command:

```batch
curl -fsSL https://claude.ai/install.cmd -o install.cmd && install.cmd && del install.cmd
```

The reverse situation produces `The token '&&' is not a valid statement separator`, which indicates PowerShell, where the prompt shows `PS C:\`.

Her colleague Tom prefers WinGet:

```powershell
winget install Anthropic.ClaudeCode
```

Because WinGet installations do not auto-update, Tom periodically runs `winget upgrade Anthropic.ClaudeCode` to pick up features and security fixes.